"Install as app" is found in the Share menu of an artifact in Claude for Mac or Windows. To turn an existing Claude artifact into a desktop app, the user updates Claude for Mac or Windows, opens the artifact, and chooses "Install as app" from that menu. Some artifacts can't be installed, including Claude Docs, Slides, and Sheets.